One subdomain under your tunnel domain corresponds to one MCP server in your private network when you use MCP tunnels on Claude Platform, which are in research preview. The proxy, the routing container you run in that network, reads the hostname of a request and forwards it to the matching server. A private server reached this way is called an upstream MCP server.